**Comparing the Validation Tools in the anthropics/healthcare Prior-Auth Skill**

The Intake & Assessment subskill of the Prior Authorization Review Skill, a Claude Code skill in Anthropic's anthropics/healthcare repository, depends on three required MCP connectors. Each one checks a different part of a prior authorization request.

| Connector | Role | Tools |
|---|---|---|
| NPI MCP Connector | Provider verification | `npi_lookup_provider(npi="...")`, `npi_verify_credentials(...)` |
| ICD-10 MCP Connector | Diagnosis code validation | `icd10_validate(codes=[...])`, `icd10_get_details(code="...")`, `icd10_search_codes(...)` |
| CMS Coverage MCP Connector | Coverage policy search and retrieval | `cms_search_all(...)`, `cms_lcd_details(...)` |

The NPI connector concerns the ordering provider, identified by a 10-digit NPI. It confirms credentials, specialty, license state and active status.

Diagnosis codes are handled in two passes. Claude is told to send all of them in one `icd10_validate` call, then call `icd10_get_details` once per code, which can be done in parallel. The second pass returns descriptions, billable status and chapter info, which are kept for matching against policy criteria.

The CMS Coverage connector finds the applicable Medicare coverage policies, known as LCDs and NCDs. It also retrieves detailed coverage criteria and checks which codes are covered. At intake, the search passes the service description, the member's state and `max_results=10` to `cms_search_all`.

CPT/HCPCS procedure codes are the exception, since no required connector covers them. A custom MCP connector may be used where one exists. Otherwise Claude uses WebFetch on three resources:

- Primary: the Physician Fee Schedule, https://www.cms.gov/medicare/physician-fee-schedule/search
- Secondary: NCCI Edits, https://www.cms.gov/medicare/coding-billing/national-correct-coding-initiative-ncci-edits
- Reference: Provider Taxonomy, https://taxonomy.nucc.org/

The skill's policy confines WebSearch and WebFetch to these listed CMS and NUCC sites.